# A conversation about cleaning up message history

Two engineers were discussing a function that tidies the `messages` array before each Claude Messages API call. Their app uses per-message effort, the beta (header `mid-conversation-output-config-2026-07-01`) in which an empty `system` message sets a new effort level.

**Ines:** My cleanup drops any message with empty `content`. That would catch `{"role": "system", "content": [], "output_config": {"effort": "low"}}`. Has it not done its job after one reply?

**Tomas:** No. The level that it sets keeps applying to later turns until some later message changes it. The message has to stay in place on every later request.

**Ines:** Could I gather those messages near the top instead?

**Tomas:** That counts as moving them. On models with preserved thinking, removing the message, moving it or inserting it earlier invalidates the thinking blocks that follow it. What the API then does with those blocks depends on `prefix_mismatch_behavior`.

**Ines:** So where does a new one go?

**Tomas:** Behind everything we have already sent. That position is also why the feature keeps the prompt cache. The earlier messages and the top-level effort value do not change, so the cached prefix still matches.

**Ines:** We sometimes add a `system` message with real instructions at the same moment.

**Tomas:** When the two are adjacent, both have to follow the placement rules for mid-conversation system messages.

**Ines:** Then the cleanup skips effort-only messages, and raising effort again means appending a second one with `high`.

**Tomas:** Right, and the first one stays where it is.